**What does the 400 "The block is bound to a different conversation" mean?**

*Claude Opus 5.5 on the Claude API returns this, and I don't understand it:*

```text
messages.1.content.0: Invalid `signature` in `thinking` block. The block is bound to a different conversation.
```

A thinking block in your history failed the prefix check of preserved thinking, which tests the content in front of that block. Either something earlier in the request was altered after Claude wrote the block, or a thinking block that sat between others was omitted or moved.

Read the start of the message for the location: `messages.1.content.0` identifies the rejected block. Read to the end as well, because the message can continue with the name of what changed.